**Q: 16,384 tokens per turn for a coding agent: how often does that truncate?**

It rarely did in Anthropic's runs on SWE-bench Pro, a benchmark of long-horizon software engineering tasks. The count depended on the model and on effort, the setting that trades cost for intelligence. With a 16,384-token cap per turn:

| Model | Effort | Attempts cut off |
| --- | --- | --- |
| Claude Opus 5.5 | `low`, `medium`, `high` | None |
| Claude Opus 5.5 | `xhigh` | 2 |
| Claude Sonnet 5.5 | `medium`, `high` | None |
| Claude Fable 5.2 | `low` | None |
| Claude Fable 5.2 | `high` | 8 of 463 |

The cut-off Claude Fable 5.2 attempts count as failures in its score. For Claude Opus 5.5 and Claude Fable 5.2, the cap cut attempts only at the highest effort tested for that model.